Skills, in Anthropic's Claude apps, are folders that contain instructions, scripts, and resources. Claude loads a Skill dynamically, and doing so improves its performance on specialized tasks. A useful way to picture a Skill is as an expertise package: it teaches Claude how to complete a specific task in a repeatable way. Skills need Code execution and file creation to be enabled in order to work.